**Is there one rule of thumb for where `cache_control` goes in a Claude API request?**

Yes. Take the set of requests that should share a prompt cache, and find the last block whose prefix (everything from the start of the prompt through that block) is identical in all of them. Put `cache_control` there.

For prompts that end in something variable, such as timestamps, per-request context or the incoming message, that spot is the end of the static prefix. The varying block is the wrong choice. In a conversation that only appends, the final block works while each turn adds fewer than 20 blocks, since earlier content stays the same and the next request's backward search finds the prior write.